A request in a Claude API Message Batch ends in one of four ways: it succeeds, errors, is canceled or expires. Those outcomes appear as the strings `'succeeded'`, `'errored'`, `'canceled'` and `'expired'`. To tell them apart in the PHP SDK, read the `type` property of each result entry's `result`, written `$entry->result->type`.

```php
foreach ($client->messages->batches->resultsStream($batch->id) as $entry) {
    if ($entry->result->type !== 'succeeded') {
        echo $entry->customID, ' ended as ', $entry->result->type, "\n";
    }
}
```